**Which platforms have a Claude Code binary?**

*Before I roll Claude Code out through npm across a mixed fleet: which OS and CPU combinations actually get a prebuilt binary?*

Eight of them:

- `darwin-arm64`
- `darwin-x64`
- `linux-x64`
- `linux-arm64`
- `linux-x64-musl`
- `linux-arm64-musl`
- `win32-x64`
- `win32-arm64`

Claude Code does not ship a binary for any platform outside this list. That matters for npm installs because the `@anthropic-ai/claude-code` package fetches the native binary as a per-platform optional dependency, for example `@anthropic-ai/claude-code-darwin-arm64`. An unsupported platform is one of the causes to check when the native binary isn't found after an npm install.